**My data is generated in memory. Must I create a temp file to upload it?**

*Our Go service builds the content at runtime, and I believed `client.Files.Upload` only accepted real files.*

No temporary file is needed. In the Anthropic Go SDK, file upload parameters have the type `io.Reader`, so an in-memory reader works just as a file from disk does:

```go
fileMetadata, err := client.Files.Upload(context.TODO(), anthropic.FileUploadParams{
	File: anthropic.File(strings.NewReader("my file contents"), "custom-name.json", "application/json"),
})
if err != nil {
	panic(err)
}
fmt.Println(fileMetadata.ID)
```

`strings.NewReader` turns the string into a reader, and the `anthropic.File()` helper attaches the file name and the content type to it. After a successful call, `fileMetadata.ID` contains the ID of the uploaded file.